An IT administrator at a school distributes a local MCP server to staff whose machines vary in operating system and software age. He would prefer that installation be gated by requirements he states up front.

The server is packaged with MCPB, which bundles a local server with its runtime. The `compatibility` block of the v0.4 manifest gates installs with three fields. `claude_desktop` is a semver range, and install is blocked if the host is older. `platforms` is an OS allowlist, a subset of `["darwin", "win32", "linux"]`. `runtimes` lists required runtime versions, such as `{"node": ">=20"}` or `{"python": ">=3.11"}`.

```json
"compatibility": {
  "claude_desktop": ">=1.0.0",
  "platforms": ["darwin", "win32", "linux"],
  "runtimes": { "node": ">=20" }
}
```

To allow fewer operating systems, he lists only those he supports in `platforms`.